**Is Claude's search results feature still limited to Anthropic's own API, or can we use it through a cloud provider? And is it ZDR eligible?**

Search results, the `search_result` content blocks that let Claude cite your own documents, are stable both on the Claude API and through cloud platforms. On the Amazon side, that covers Amazon Bedrock, Amazon Bedrock (bedrock-runtime) and Claude Platform on AWS. On Google's side, it covers Claude Models on Google Cloud in both the Anthropic managed and Google managed forms. Microsoft Foundry has it as stable too. The feature is ZDR eligible, with the qualification that restrictions apply to Covered Models.